The `dpa-review` skill belongs to the Privacy Counsel Plugin (`privacy-legal`) in Anthropic's claude-for-legal GitHub repository. It reviews data processing agreements (DPAs) and is bi-directional: one skill covers both customer DPAs and vendor DPAs. Which of the two directions applies is auto-detected, or it can be asked about. A review starts with the slash command and a file:

```
/privacy-legal:dpa-review customer-dpa.pdf
```

Its output, like every output of the plugin, is a draft for attorney review.